Putting long documents ahead of the query improves results in text prompts, and a matching habit helps with pictures. For `claude-opus-5-6` and the other Claude models that accept image input, results are best when a receipt, photo or chart appears in the message before the question about it. Some applications need instructions first or images mixed in among text, and those layouts still perform well. When there is a free choice, the one to prefer is the image-then-text structure: `image` block first, `text` block second.